# The conformance gate for MCP Standards Track proposals

In the Model Context Protocol (MCP) project, a Specification Enhancement Proposal (SEP) is a design document that specifies a feature or process and gives its rationale. A Standards Track SEP covers a new protocol feature or implementation, or an interoperability standard supported outside the core specification. When such a SEP introduces or modifies observable protocol behavior, acceptance by the Core Maintainers is not enough for the `final` status. Three things must first be true of the conformance repository at github.com/modelcontextprotocol/conformance:

1. It holds a scenario that is tagged with the SEP number and targets the repository's draft spec-version tag.
2. It holds a traceability file for the SEP.
3. The scenario passes against the SEP's reference implementation.

The traceability file is called `sep-NNNN.yaml`. It accounts for each MUST, MUST NOT, SHOULD and SHOULD NOT in the proposal's Specification section, pairing the statement with either a check ID or a documented exclusion. An exclusion that exists because of a framework gap also needs a tracking issue. The file's format, along with the dispute process, is defined in SEP-2484.

Some proposals skip this gate. Process SEPs and Informational SEPs are exempt, and so is a Standards Track SEP that has no observable protocol behavior. That last group includes documentation clarifications, schema annotations that leave validation unchanged, and implementation-hardening recommendations.

The deadline for the scenario is `final`, not review. Having it written before Core Maintainer review is encouraged, but a SEP can go to review without it.